An organization may run a Model Context Protocol (MCP) server inside its private network and want its members to reach that server while they work in claude.ai. On the Claude Enterprise plan, the server can be added as a custom connector even though it is private. The feature that makes this possible is the MCP tunnel, which links the organization's network to Anthropic.